**Which fix should I choose for a P-384 failure: TLS 1.3 or the curve?**

*Our client can't complete a handshake with a P-384 certificate, and I hear Claude's hosts are switching to those keys. I see two suggested remedies. Are they equivalent?*

Either one fixes the handshake, but enabling TLS 1.3 is the recommended choice. The alternative is to enable the P-384 elliptic curve, which is named `secp384r1`. What separates them is that the Claude API will require TLS 1.3 in the future, so a client that only gains the curve will still need TLS 1.3 later. Whichever you pick, add it alongside your current settings. Keep your existing TLS versions and curves enabled, because turning them off can break connections.